Ten percent of all US COVID-19 tests were processed by a single lab startup, according to that company's internal estimates. Founded in 2020, it moved into insurance and launched a health plan in 2022, which it sells to employers. Once a member completes a Baseline Visit, in-network care under the plan carries a $0 copay and a $0 deductible. The company is Curative, and its three founders are President Tami Wilson-Ciranna, CTO Isaac Turner and CEO Fred Turner.